Wen, a data analyst writing her first Claude Code plugin, has stalled because she believes she must set up somewhere to publish it before she can even try it out.

A marketplace, where teammates install plugins by name, isn't needed to run a plugin that is still being written. Claude Code can load it directly from disk or a URL. The `--plugin-dir` flag loads a directory or `.zip` archive for one session. The `--plugin-url` flag fetches a `.zip` archive from a URL for one session, and it should point only at archives she controls or trusts. The `claude plugin init` command scaffolds a plugin under `~/.claude/skills/` that loads across sessions, unless an administrator has blocked skills-directory plugins.

```bash
claude --plugin-dir ./report-tools
claude --plugin-url https://example.com/report-tools.zip
claude plugin init my-tool
```

For a quick trial of her existing folder, Wen uses the first line.